Before handing automation a credential that can manage admins through the Admin API (invite, promote, change or remove them), check how that automation treats admins. With such a credential it can strip the admin role from a Claude Console organization's admins or remove them entirely. The warning applies to scripts that copy members and their roles from another system, for example an HR system or an identity provider.